**Browser sign-in stalls and dashboards go quiet**

After Diego tightened a proxy rule to require a token header on every path, two things broke at his fintech startup: developers couldn't finish signing in through the browser, and the usage dashboard stopped updating. The proxy fronts a Claude apps gateway, the self-hosted service that signs Claude Code users in with SSO and relays their telemetry.

Claude Code v2.1.341 or later supplies such a header through `customHeadersHelper`, a settings key naming a script that prints it. The proxy still has to let two groups of requests through without the header:

- Browser sign-in requests to `/device`, `/device/deny`, and `/oauth/callback`
- Telemetry exports to `/v1/metrics`, `/v1/logs`, and `/v1/traces`

Diego's blanket rule covered all six paths. He adds them as exemptions in the proxy, which keeps browser sign-in and telemetry working.